**I've estimated jobs for years. What does Claude for Manufacturing do when an RFQ lands, and where do its cost numbers come from?**

When a new job comes in, you can ask Claude to read the customer's request, list what's missing from it, compare costs on similar jobs and draft the quote for release. Checking and releasing the quote stays with you as the estimator.

For the numbers, Anthropic's Claude for Manufacturing plugin has an Oracle NetSuite connector. When Claude drafts a quote, it pulls actual orders, inventory, production steps and job costs from NetSuite, so new work is priced against those records.